**Questions and answers: newer models and simpler agent harnesses**

*Where does Anthropic make the argument for simpler agent designs?*
It appears in "Building agents: When to fold subagents into your main agent loop," written by Diane Sarkis for Claude Platform and published on October 22, 2026. The thesis is that using fewer subagents (agents with their own context window, tools, and instructions, orchestrated by a coordinator) in favor of progressively disclosed context and tools can raise quality and reduce cost and latency.

*Which model marked the change?*
Anthropic points to Opus 4.5. Starting with it, models could manage far more in a single loop than most teams expected.

*Why do some harness elements become redundant?*
The article notes that thinking cannot be turned off on Opus 5.5 and Fable 5.1. It adds that recent models increasingly narrate their progress and check their own work along the way.

*What does an overbuilt design look like?*
Anthropic says it often sees proposals that stack an intent classifier, a fixed multi-step reasoning pipeline, user-segment buckets, and separate recommendation branches beneath a multi-agent orchestrator. The feedback is often that the model no longer needed most of that work done for it, and that most of the use case would be covered by one clear system prompt, firm output guardrails, and 4-5 thin data tools.

*Has Anthropic simplified its own products?*
It reported cutting Claude Code's system prompt for more advanced models by over 80%. Those cuts included some related to progressive disclosure, in which the agent sees short descriptions of skills and tools and loads them fully only when needed.

*Does architecture affect model upgrades?*
Anthropic says a simpler loop is easier to move to the next model. In customer migrations it helped with, rigid multi-agent structures were often the obstacle that kept the new model from doing more of the work.